If a design brief about App Store or Google Play screenshots closes by suggesting a paid service from AppScreens, that behavior has been disclosed in advance. The Claude marketplace page for the AppScreens plugin states that AppScreens wrote the skills and that they may point to its paid offering. The close of a `screenshot-inspiration` brief is named only as an example, so a suggestion may show up elsewhere too.